**Editing a role that a colleague left behind**

Kenji inherited an AWS account from a colleague who had once started the Office assistant setup. The role is already in place, and Kenji needs it to accept a different sign-in app without losing what is configured.

The Bedrock setup for the Claude Office add-in, in Anthropic's claude-for-msft-365-install plugin, covers this case. If the `ClaudeBedrockAccess` role already exists, the `aud` (audience) condition in its trust policy must list the client ID of the app that the add-in signs in as.

The warning concerns how the change is made. `aws iam update-assume-role-policy` replaces the whole trust policy, so anything missing from the submitted document is gone. The edit should start from the current policy, read with:

```bash
aws iam get-role --role-name ClaudeBedrockAccess --query Role.AssumeRolePolicyDocument
```

Kenji adds the client ID to the `aud` condition in that document and submits the complete result with `aws iam update-assume-role-policy`.